An identity engineer at a retail chain, Sofia, already has staff signing in to Claude through PingFederate. The company is on a Claude Enterprise plan, and the next request on her list is for PingFederate to feed user accounts to Claude.

SCIM provisioning is the fit, and it is available only on Enterprise plans and eligible Console organizations, so her company qualifies. In PingFederate, Sofia configures an outbound provisioning channel and points it at the SCIM endpoint shown in the WorkOS setup flow. She finds that flow in Claude's Identity and access settings at claude.ai/admin-settings/identity; a Console organization would use platform.claude.com/settings/identity. PingFederate configurations vary significantly by version and deployment, so the exact screens may differ, and Claude's Support team can give PingFederate-specific guidance.